Clinical trial information reaches Anthropic's Bio-Research plugin through an included ClinicalTrials.gov MCP server, and the EU Clinical Trials Register is given as an alternative that is not among the included servers. Both belong to the Clinical trials connector category, which the plugin's files in anthropics/knowledge-work-plugins denote with the placeholder `~~clinical trials`.